# Fill-in exercise: events in and out of a session

The Python fragments below come from a client for async tools in Claude Managed Agents (beta, header `managed-agents-2026-04-01`), which runs a custom tool in the background during a turn. Complete blanks A to F.

```python
with client.beta.sessions.events.___A___(session_id) as stream:
    client.beta.sessions.events.___B___(
        session_id,
        events=[{"type": "user.message",
                 "content": [{"type": "text", "text": "Deploy main to staging."}]}],
    )
```

```python
# After the tool raised an exception
events=[{
    "type": "___C___",
    "___D___": call_id,
    "content": [{"type": "text", "text": text}],
    "is_error": ___E___,
}]
```

```python
case "session.status_idle":
    if event.stop_reason.type != "___F___":
        break
```

## Answers

**A: `stream`.** The stream is opened as a context manager first, and the message that begins the turn is sent from inside the `with` block.

**B: `send`.** This one method delivers user messages and tool results alike. In both, `content` is a list of text blocks.

**C: `user.custom_tool_result`.** The second fragment is also passed to `client.beta.sessions.events.send`, with the session ID as the first argument.

**D: `custom_tool_use_id`.** Its value, `call_id`, is the `id` of the `agent.custom_tool_use` event that requested the tool. That match is how a result finds its call.

**E: `True`.** The tool failed. A successful run would carry `False`.

**F: `requires_action`.** With this stop reason a call is still waiting on the client, so the loop reads on. When the stop reason is `end_turn`, the turn has finished and the loop breaks.